**What Java unions keep and lose on API version 2026-10-21**

Branching on a union's variant needs no rewrite when you upgrade to Claude Java SDK v3, while some code that creates a union value does. One-value `type` enums are gone, so a union cannot accept one for a class that is left without required fields. `ofAlwaysAllow(type)` is an example of a removed overload, and the policy object itself is built with `BetaManagedAgentsAlwaysAllowPolicy.builder().build()`. For inspection, keep calling the union's `is*()` and `as*()` methods or its visitor.